Lucía wants to try her team's formatter plugin for one afternoon, and once in a scripted run, without installing it permanently. The project's settings enable it, and she has already added the team's git-hosted plugin marketplace to Claude Code. That marketplace's `marketplace.json` lists the plugin by the relative path `./plugins/formatter`.

A Claude Code plugin listed that way can load without an install. In an interactive session, Lucía runs `/reload-plugins`, which loads it for the current session only, so she repeats the command in any later session. For one non-interactive `-p` run, she sets an environment variable:

```shell
CLAUDE_CODE_SYNC_PLUGIN_INSTALL=1 claude -p "Format the changed files"
```

If she later wants the plugin at every session start, she runs `claude plugin install <name>@<marketplace> --scope project` from the project, using the plugin's key in `enabledPlugins`.